**New to Claude structured outputs. Why is there a rule against PHI in the JSON schema when it's allowed in the prompt? They're in the same request.**

They travel together but are handled separately. The Claude API compiles your JSON schema into a grammar and caches it apart from message content, and that cached schema doesn't get the protections for protected health information (PHI) that prompts and responses get. Structured outputs are HIPAA eligible, but PHI must stay out of schema definitions, including:

- property names
- `enum` values
- `const` values
- `pattern` regular expressions

PHI belongs only in message content, meaning prompts and responses, where HIPAA safeguards protect it.